Consultants at a small agency juggle several clients in one afternoon, and their finance lead wants each conversation's model requests marked with the client it was for. The agency's developer first tried fixed headers, then tried making the login script print a different header each time, and neither could tell one chat from another.

That limit is built into Claude Desktop on 3P, the third-party mode of Claude Desktop. The key `inferenceCustomHeaders` adds headers to every model request, and the script set in `inferenceCredentialHelper` can print headers alongside the credential, but neither can give an individual chat, task, or Code session its own header value. A tag in `usageTags` can. For per-conversation labels like the client name, the developer should use a `usageTags` tag, and keep the other two keys for routing and tenant headers and for per-user values.